**Q: I'm new to these Claude Code links and I want to share one with my whole team. Should I give it a folder path or the GitHub repo name?**

That depends on where your teammates keep the project. A Claude Code deep link is a `claude-cli://open` URL, and it offers two parameters for choosing the working directory.

Use `cwd`, an absolute path, when everyone who clicks the link has the project at that same path. A standardized devcontainer or VM image is the typical case.

Use `repo`, a GitHub `owner/name` slug, when the link is shared and each person clones to a different location. Claude Code resolves the slug to a local clone it has seen before on the clicker's machine, or opens their home directory if there's no match.

Don't include both, because `cwd` wins and `repo` is ignored.